A recipe-planning service using the Claude API has one projected cost per task for a stronger model tier at low effort. The number lands above the next tier down at medium effort, so the developer wants to declare the stronger tier unable to save money.

One figure cannot support that verdict. In measured cost searches, projection errors have run about 2× optimistic and 2.8× pessimistic, so a bare point estimate does not establish "can't." The cost-plausibility screen, which decides which tiers stay in a model × effort search, asks whether any projection within the error band puts the tier's low cell under the next tier's medium cell. If one does, the tier stays. Removing it would additionally require an absence of token-economy evidence that it closes the gap in this workload's regime.